Kenji's private repositories live on a git server that needs a login. His runner machines have always cloned with credentials stored on the machine, and he plans to keep doing so.

Behind Claude Code's self-hosted Agent Proxy (public beta), that plan doesn't work for a runner without Anthropic-managed git. Unless a `checkout` hook prepares the repository, such a runner sends its HTTPS clones through the proxy and leaves out the machine's own git sign-in. Kenji needs to add a credential for the git host in a Claude Tag bundle, the set of allowed hosts and credentials that applies to his runners' sessions.

Cloning from a `checkout` hook is no workaround. On a runner without Anthropic-managed git, the hook's own clone skips the proxy, so the runner egress rule, which limits what runners can reach, blocks it.